A bioinformatics researcher plans to leave a data pipeline task running while she is at the lab bench. Her question is what happens if the automated safety check refuses a step while she is away: does the whole job simply stall?

Anthropic's August 7, 2026 article describes how Claude Code handles this in auto mode, where a classifier screens each tool call in place of permission prompts. When the classifier blocks an action, Claude usually finds a safer way to proceed on its own or asks the user directly for the go-ahead. There is also a limit for cases where it can't make progress. After three blocks in a row, or twenty blocks across a session, Claude Code falls back to manual approvals, so she would again be approving actions herself.